**Finding requests to raise a spend limit**

Requests to increase a spend limit are served from `/v1/organizations/spend_limit_increase_requests`, a path that is not nested inside `spend_limits/`. A `GET` on that path gives `Page<SpendLimitIncreaseRequest>`, and a `GET` with `/{spend_limit_increase_request_id}` appended gives a single `SpendLimitIncreaseRequest`. The Anthropic Rust SDK nests the accessor differently from the URL: `retrieve(IncreaseRequestRetrieveParams)` for one request and `list(IncreaseRequestListParams)` for the page are both found on `client.organization().spend_limits().increase_requests()`.

```rust
// params: IncreaseRequestRetrieveParams -> SpendLimitIncreaseRequest
client.organization().spend_limits().increase_requests().retrieve(params).await;
```